**An old shell alias of mine launches Claude Code with `--enable-auto-mode`. Is that still how you turn auto mode on?**

Not anymore. The `--enable-auto-mode` flag was removed in Claude Code v2.1.111, so your alias is out of date. Auto mode is now in the `Shift+Tab` mode cycle by default, which means no flag is needed to make it appear there.

If you'd like the session to begin in auto mode, use the permission mode flag instead:

```bash
claude --permission-mode auto
```

Swap that into your alias in place of the removed flag. If you only want auto mode available to switch into, plain `claude` is enough.